An architecture studio runs its agent's tools on the office workstation where the drawings already live. The agent finishes a materials schedule, and the developer's download code, written for cloud sessions, retrieves nothing.

The studio is using a Claude Managed Agents (beta) self-hosted sandbox, in which the agent loop stays with Anthropic while `bash` and file operations execute in a container the developer controls. Such a sandbox has no `/mnt/session/outputs/`, and its worker doesn't upload deliverables, so Files API output capture is unavailable. Instead, the developer picks an output directory under the working directory and names it, by full path, in the agent's system prompt. If the studio's working directory is `/srv/studio/agent`:

```
Save every finished schedule in /srv/studio/agent/deliverables/.
```

Collecting the files is then the studio's job; its own code copies them from that folder once the agent is done.